**Safe way to print Claude's reply in PHP?**

*What's the idiom for getting the text out of a response? Sometimes I want all of it, sometimes only the first piece.*

With the Anthropic PHP SDK, loop over `$message->content` and test each block's type, since the array can hold thinking and tool-use blocks as well as text. This prints every text block:

```php
foreach ($message->content as $block) {
    if ($block->type === 'text') {
        echo $block->text;
    }
}
```

For just the first text block, leave the loop after the first match:

```php
foreach ($message->content as $block) {
    if ($block->type === 'text') {
        echo $block->text;
        break;
    }
}
```

Both versions read `->text` only on text blocks, whichever kind of block comes first.